**Q: We run Claude Managed Agents sandboxes on GKE and turned on hostname egress in the `cma-sandboxes` Helm chart. So DNS queries are filtered and internal ranges are carved out too, right?**

Neither is the case. The optional hostname egress mode, `egress.mode: fqdnGke`, has two known gaps in the `cma-sandboxes` chart for Claude Managed Agents self-hosted sandboxes. First, DNS lookups are not filtered in this mode. Second, the mode comes with no list of excluded internal ranges. Account for both when you decide whether `fqdnGke` gives your sandboxes the confinement you expect. The mode also has a prerequisite: the GKE cluster must use Dataplane V2.